**Our on-call lead is drafting the rollout plan for Claude Haiku 5.5. The code changes are ticketed. Is there anything on the capacity side that we could be missing?**

One item sits outside the code: Priority Tier. Claude Haiku 5.5 does not support it. If your organization holds a Priority Tier commitment on Claude Haiku 4.5, traffic that you send to `claude-haiku-5-5` won't run on Priority Tier, so plan capacity for the new model separately and do it before you switch. Put that planning on its own line in the rollout plan, apart from the Messages API edits such as the model ID swap. The item applies only to organizations that hold such a commitment on Claude Haiku 4.5.